Scoping a Claude Tag Bundle credential leaves far more room for hosts than for paths. You can list as many as 100 hosts, and at least one is needed, in `allowed_hosts`. Only 8 paths of at most 128 bytes apiece fit in `path_prefixes`. The credential's label has a ceiling of 255 characters in `display_name`. These bounds belong to the Claude Tag API, a beta available only to Claude Enterprise organizations.